**Design note: what an organization can observe about Claude Code use after 2.1.311 and 2.1.312**

This note covers four changes that affect dashboards and user identity. Claude Code 2.1.311 shipped on October 26, 2026, and 2.1.312 on October 27, 2026.

*OpenTelemetry events.* With 2.1.312, Claude Code stopped sending the `claude_code.safety_event` event. A panel or alert built on that name receives nothing from updated clients.

*MCP server names.* The same release changed `mcp_server.name`. For remote MCP servers that have a fixed URL and are declared by plugins from the official Anthropic marketplace, it began reporting the real server name where it used to report `custom`. A chart grouped by this value will show those servers separately.

*VS Code sessions.* In 2.1.311 the VS Code extension began to follow the editor's own telemetry setting. While that setting is off, the extension starts Claude Code sessions with `DISABLE_TELEMETRY` set. Such sessions send neither usage metrics nor error reports, and they fetch no feature flags.

*Skills in Slack.* Claude Tag, which runs Claude in Slack, gained a Skills view in its analytics in 2.1.311. The view shows how often Claude runs each attached skill in Slack channels and which skills go unused. Usage links were added in admin settings along with it.

*Identity at the gateway.* The Claude apps gateway received `oidc.user_id_claim` in 2.1.312. It lets the gateway identify people by an id_token claim other than `sub`. An organization on Microsoft Entra ID, for example, can use the `oid` claim.